Conveying the key capabilities of a new feature to engineers once meant lengthy specification documents at Chronograph, a portfolio monitoring platform for private equity investors. With Claude Enterprise, the Product team can instead build working prototypes as Claude Artifacts. The result was summed up as "turning PRDs into prototypes at speed," where a PRD is a product requirements document. The phrase belongs to Michael Bridge, Chronograph's Co-Founder and CTO, quoted in Anthropic's case study.